To control which API operations a principal may perform, and in which workspaces, an administrator of Claude Platform on AWS writes standard AWS IAM policies that allow or deny individual actions. Every platform action is a prefix, a colon, and an action name:

```text
aws-external-anthropic:<Action>
aws-external-anthropic:CreateInference
```

The second line is a concrete example of the pattern in the first. That prefix, `aws-external-anthropic`, is the IAM action namespace, and the same string is the service name used when signing requests with SigV4.